**Q: What does `streamStream()` hand back in the Anthropic PHP SDK? Do I register callbacks on it or parse the SSE lines myself?**

Neither is needed. The object that the beta Claude Managed Agents method `streamStream()` returns can go straight into `foreach`, and each pass yields one session event. You tell the events apart by the `$event->type` string, with values such as `agent.message`, `agent.tool_use` and `session.status_idle`. Once the loop has broken, release the stream with `$stream->close()`.

```php
$stream = $client->beta->sessions->events->streamStream(
    $session->id,
    requestOptions: ['transporter' => new GuzzleHttp\Client(['stream' => true])],
);

foreach ($stream as $event) {
    echo "{$event->type}\n";
    if ($event->type === 'session.status_idle' && $event->stopReason->type !== 'requires_action') {
        break;
    }
    if ($event->type === 'session.status_terminated') {
        break;
    }
}
$stream->close();
```

This sketch only prints types. A real loop also answers paused tool calls.